Destroying or replacing a federation issuer through the Anthropic Terraform provider archives it, and by default Terraform refuses to do either. To get past the refusal, the configuration must first switch the protection off, and that change must be applied before the destroy or replace is attempted. The guard is the optional boolean `deletion_protection` on the `anthropic_federation_issuer` resource, whose default value is `true`.

```terraform
resource "anthropic_federation_issuer" "example_federation_issuer" {
  issuer_url          = "https://token.actions.githubusercontent.com"
  name                = "github-actions"
  deletion_protection = false
}
```